**We added one tool definition halfway through a Claude Opus 5.6 session and the next call failed with `The block is bound to a different conversation`. Why would a tool matter?**

Because `tools` is one of the things a thinking block is tied to. Claude Opus 5.6 has preserved thinking, and on models with that feature every thinking block is bound to what preceded it: the `system` prompt, the `tools` and all earlier messages. The Claude API runs a prefix check to see whether that content is still the same. When you changed `tools`, the thinking blocks already in your history failed the check, and a request in that state can get a 400 error. An edited system prompt or a rewritten earlier message fails the check in the same way.